**Mixing client.files and client.beta.files in one script: a bug waiting to happen?**

*I list a Claude Managed Agents session's files with `client.beta.files.list`, then fetch them with `client.files`. A colleague says everything has to go through beta. TypeScript SDK.*

Your colleague is overstating it. Upload and download work on `client.files` as well as on `client.beta.files`. The session-scoped list call goes through the `beta` namespace for a single reason: to pass the `managed-agents-2026-04-01` header, which filtering by `scope_id` requires.

```ts
client.beta.files.list({
  scope_id: session.id,
  betas: ["managed-agents-2026-04-01"],
});
```

That namespace doesn't add the header automatically, so keep `betas` on the list call. Your downloads can stay where they are.